**Tools named for agreements in a Claude marketplace plugin**

Connecting with agreement data through natural language is a use that one Claude marketplace listing describes, and four of its tools carry "Agreement" in their names. Two are `getAllAgreements` and `getAgreementDetails`. The other two, `getAgreementFilterSkill` and `getEnvelopeVsAgreementSkill`, share the ending `Skill`. These four are the agreement tools of the Docusign plugin for Claude.